**I throw an exception on every `stop_reason` except `end_turn` and `tool_use` in my streaming tool runner code. A reviewer called that too blunt. What should it be?**

Your reviewer has a point. With the tool runner in Claude's TypeScript SDK, a plain text answer that was truncated, for example by `max_tokens`, needs no exception when the turn has no tool call. The loop ends and the runner returns the shortened text as the final message.

Two values do call for a stop: `refusal` and `schema_enforcement_failed`. A refusal can cut a tool call off mid-input, so that turn's tools should never run.

```typescript
const message = await messageStream.finalMessage(); // one runner turn
if (message.stop_reason === "refusal") break;
if ((message.stop_reason as string) === "schema_enforcement_failed") {
  throw new Error("output never matched the schema");
}
```

Turns that carry a tool call are stricter: stop on any reason other than `tool_use` or `pause_turn`, and that includes `end_turn`.